Sending invoices, estimates and payment links from Claude, or getting reports, bills, customers, payroll and loan details, is still possible for a limited time with a retiring tool. The December 7, 2026 Claude changelog says these uses continue until January 2027, when that tool, the older Intuit QuickBooks connector, stops working.